**After repointing a session at our own sandbox, this came back. What triggers it, and how do I get my code to the agent now?**

```
Environment env_... is a self-hosted environment. `resources` are not supported with self-hosted environments.
```

Claude Managed Agents returns that 400 when a `file` or `github_repository` resource is attached on a self-hosted environment. Anthropic mounts those two resource types into the container only in `cloud` environments; with `self_hosted`, delivering the content falls to you.

Remove the `file` or `github_repository` resource and put a pointer to the content, such as the repository's location, in the session's metadata with `sessions.create(metadata={...})`. Your orchestrator then fetches the file or clones the repository before dispatching the work. Despite the message's broad wording, `memory_store` remains an accepted resource type on self-hosted environments.